**No need to resend every key to edit one**

An agent that carries ten keys of labels needs only one of them in the request when one value changes. The other nine are preserved, because the Claude Managed Agents beta merges this field key by key. The consequence is that omission never removes anything: a stale key disappears only when an update sets its value to `null`. The field that behaves this way is `metadata` (C#, Go: `Metadata`), in contrast to array fields such as `tools`, which are fully replaced by the new array.